**Q: I'm working through Anthropic's agent-sdk-workshop repo, and my breakout agent needs to do something none of the included tools handle. Where do the tools live, and can I add my own?**

A: Yes, you can. The shared tool library in the agent-sdk-workshop repository is one Python file, `02-breakouts/_shared/tool_library.py`, and it ships with 19 tools. A capability outside those 19 is added by writing a new tool in that same file, as an async function marked with the Agent SDK's `@tool` decorator, and then registering it there.

Two existing tools show the range to expect. `list_memories` is the simplest, with two lines of logic. `query_metrics` is the most complex, at about 30 lines including mock data generation. A new tool will usually land somewhere between them.